A Safety Case under Enterprise Frontier Safeguards (EFS) on Claude Platform is the customer's to notice and answer when that customer holds their own bucket. Anthropic sends the customer no notification about it, and the company serving the customer can't reply on their behalf. The customer therefore sets up alerts for new files and answers with a response file. With a Google Cloud Storage bucket, this happens in the customer's own folders. The serving company should tell the customer all of this during setup.